**Rules shared by both kinds of Resumable Messages refusal retry**

A Resumable Messages retry on another model (Claude API, beta) either takes over the refused turn or starts it again, and some rules cover both outcomes. The incomplete block, meaning the one left unfinished at the refusal, is never shown to the other model, so the application removes it from its display. Besides `resumption`, the request may change the fields that a fallback credit retry can change, including those that can be removed but not added.